A camera rental shop has just loaded its pickup, return and late-fee articles into a prompt for Claude, along with a reply template. The developer wants a quick look at how the articles get used, without spending the afternoon inventing customer messages.

With retrieval, which grounds Claude's answers in a fixed information set, the prompt can finish by asking Claude to quiz itself. Anthropic's IT support example puts this request right after the reply format:

```text
<response>
  <kb_entry>Knowledge base entry used</kb_entry>
  <answer>Your response</answer>
</response> Write some test questions for yourself and answer them using the knowledge base, just to make sure you understand how to use the knowledge base properly.
```

In that example Claude produced two test scenarios, a forgotten password and working from home, and answered each inside the required `<response>` format. The shop's developer can read such trial answers against the rental articles.